**Choosing a password safeguard when a pooler lacks SCRAM**

Your database password can be captured by a host that pretends to be your database, a risk to check in the self-hosted Claude Managed Agents upgrade to 0.20.0. It concerns each password-based connection string except the Compose stack's own, which stays as it is. Where the database and any pooler both support SCRAM authentication, `require_auth=scram-sha-256` is an option. Where either one lacks that support, use `sslmode=verify-full`.